**Containing command and event renames in Zoom Virtual Agent code**

If a command or event gets renamed, a Zoom Virtual Agent integration can keep the change isolated by holding its bridge constants in one central place. A companion practice puts every SDK call behind a readiness gate, a check that the SDK is ready before the call goes through. Both practices are part of the stability strategy recommended by the virtual-agent skill of the Zoom plugin, a partner-built Claude plugin in the anthropics/knowledge-work-plugins repository.